**An upload refused because storage is full**

Greta manages automation for a recipe publisher. Her upload of new formatting instructions to Claude worked last month, but today it returns HTTP 400 every time, even though the folder is laid out as before and she has resent it three times.

The request goes to the Claude API's `POST /v1/skills`, which creates a Skill from uploaded files. In the response body, `error.details.error_code` reads `storage_quota_exceeded`. That code means the organization's file storage quota is exhausted. The quota belongs to the organization, so the cause is not the layout of her folder, and resending alone does not free any space. The fix has two steps in order: delete files to free up space, then retry the upload. Greta clears out files her organization no longer needs and sends the same request again.